**Q: Our organization has lots of repositories. If someone mentions Claude in one of them, is it true that it stays confined to that one?**

Yes. In Claude Code Action, Claude has access only to the repository and the pull request or issue context in which it was triggered. The documentation lists "Execute Commands Outside Its Context" among the things Claude cannot do, and gives this limited access as the explanation. A mention on an issue in one repository gives Claude that repository and that issue to work with. Your other repositories are not part of that context, so Claude does not have access to them from that run.